**Downloading a batch's output from the shell on the Claude API**

To pull the results of a Message Batch from a terminal, set `MESSAGE_BATCH_ID` to the batch's ID and `ANTHROPIC_API_KEY` to your key, then run:

```bash
curl https://api.anthropic.com/v1/messages/batches/$MESSAGE_BATCH_ID/results \
    -H 'anthropic-version: 2026-10-21' \
    -H "Authorization: Bearer $ANTHROPIC_API_KEY"
```

The reply is a `.jsonl` stream whose lines are not guaranteed to follow request order; each line's `custom_id` ties it to its request. This command calls the Claude API's Retrieve Message Batch results endpoint, `GET /v1/messages/batches/{message_batch_id}/results`.